**Limiting terminal shell commands requires hosts listed by name**

Shell commands run by Claude Code in the terminal may reach every host even when the Enterprise Admin Console holds an egress allowlist and the terminal follows the console's settings. The cause is a list built entirely of objects, for example `{ "host": "$packageManagers", "surfaces": ["claude", "code"] }`. Objects aren't passed to the terminal, so such a list leaves the sandbox there switched off. An administrator of Claude Desktop on third-party (3P) who wants these commands restricted must name hosts, such as `"docs.example.com"`, in `allowedEgressHosts`.